**I'm skimming the Code with Claude lineup, and I have the impression that the Myrealtrip and AICX talk wasn't only technical and was also meant to cover how teams work. Have I got that right?**

Yes. The description of the Myrealtrip and AICX session on claude.com laid out two parts. The first was a case study of airline refund fee calculation, covering the problems that appeared when an LLM was asked to handle the math. The speakers then planned to "extend the same lens to teams." In that second part they would discuss what an AI-native operating model looks like "when the bottleneck is no longer writing code, but deciding what to ship."